**Before I write the runner: which performance field names does the eval viewer look for out of the box?**

The full viewer for `/claude-api build-eval` evals draws its default perf columns from these `results.jsonl` keys, matched by exact name:

```json
{
  "latency_s": 3.2,
  "tool_calls": 2,
  "web_searches": 1,
  "usage": {
    "input_tokens": 900,
    "output_tokens": 210,
    "cache_read_input_tokens": 0,
    "cache_creation_input_tokens": 0
  }
}
```

A renamed key won't be read, and columns for values you never tracked display zeros. When your runner skips some of these, or your flow has different per-case fields that matter more, add a `perf_fields` list to `.claude/hillclimb/<flow>/_state.json` so the table shows what you really measured.